Picture a report generator whose output from Claude Sonnet 5 could reach 250k tokens. The synchronous Messages API cannot deliver that, as its limit for this model is 128K. The route that can is batch processing, which also costs 50% less for input and output tokens. The developer submits the work to the Message Batches API and adds the beta header `output-300k-2026-03-24`, which permits as many as 300k output tokens.